**`client.messages.create` with an uploaded PDF (Python)**

`client.messages.create` can summarize a PDF stored in the Claude Files API without the PDF being sent again. The request pairs a `text` block holding the instruction with a `document` block. The variable `file_id` must hold the `id` field from the upload response, for example `uploaded.id`. File IDs should stay server-side and never be accepted from end users, because any API key with access to the workspace can read its files.

```python
response = client.messages.create(
    model="claude-opus-5-6",
    max_tokens=1024,
    messages=[
        {
            "role": "user",
            "content": [
                {"type": "text", "text": "Please summarize this document for me."},
                {"type": "document", "source": {"type": "file", "file_id": file_id}},
            ],
        }
    ],
)
print(response)
```